A customer support lead glances at the on-call channel between calls and needs to know in one word whether checkout is healthy. The weather routine in the fictional `weather-week.md` example of Anthropic's anthropics/oncall-kit repository summarizes health as a mood, such as `sunny`, `partly_cloudy` or `overcast`. The tiers come from the tier table in `ONCALL.md`. In the example, a decline rate at 1.9× baseline and climbing counts as overcast under that table.

The routine does not post after every check. Gates are the conditions that trigger a post, and when a full cycle fires none of them, the routine skips because what the channel already shows is still accurate:

```
Tue 13:10  full cycle · sunny · no gate fired · skip ("channel picture current")
```

For the support lead, silence after a full cycle like this one means the last posted picture still stands.